A shipping supervisor is asked which deliveries contained parts from a suspect lot. Her plant runs Infor M3, and she expects the system to name them outright.

The `ncr-writeup` skill in Anthropic's Claude for Manufacturing plugin warns that it won't. The skill writes nonconformance reports and locates shipped parts from ERP shipment records, but it notes that Infor M3 delivery lines carry no lot. Without a lot on the line, a delivery can't be tied directly to the suspect lot. The lines give only candidate shipments, matched by part and date, and each one is unverified until confirmed. So when Claude lists deliveries from Infor M3, the supervisor should read them as candidates to confirm. The skill points to `../../shared/erp-connectors.md` for this limit.